Every Monday, an operations lead at a warehouse-software company asks how last week's tokens for the inventory assistant were split across service tiers. The developer has been answering from application logs, adding up seven days by hand.

One call to the usage endpoint of the Usage and Cost Analytics API (beta) replaces that. Filter to the assistant's workspace and API key, group by `service_tier`, and set no time bucket. The result is one row per tier, each covering the whole week. With the Python SDK, which sends the beta header automatically:

```python
client = anthropic.Anthropic()

rows = client.beta.organization.analytics.usage.list(
    starting_at="2026-09-01T00:00:00Z",
    ending_at="2026-09-08T00:00:00Z",
    workspace_ids=["wrkspc_01JwQvzr7rXLA5AGx3HKfFUJ"],
    api_key_ids=["apikey_01Rj2N8SVvo6BePZj99NhmiT"],
    group_by=["service_tier"],
)

for row in rows:
    print(f"{row.group.service_tier}: {row.usage.total_tokens}")
```

Different filters combine with AND, so only requests matching both the workspace and the key are counted. The API key dimension applies only to Claude Console organizations.